`gcp_service_account_key` is the Claude Tag Bundle credential type in which Claude Tag obtains an access token from Google and attaches it to Claude's request. The credential's `allowed_hosts` should list the hosts of the Google APIs that Claude calls, such as `storage.googleapis.com`. Google's token host doesn't need an entry. The type is set through the Claude Tag API, which is a beta open to Claude Enterprise organizations only.